A community radio station's agent grabs jingles from a sound library. After the redirects, the file's address has grown a long tail of signature parameters, and the developer's first fix is to run the whole string through an escaping helper.

Trimming is the step that the browser use tool (`browser_toolset_20260801`) calls for. A download entry's `url` in `state_changes` comes from the remote server and often carries signed query-string credentials once redirects finish. Strip the query parameters you don't want in Claude's context, and sanitize the value before reporting it or building a filesystem path from it:

```json
{ "type": "download_started", "download_id": "dl-1", "url": "https://example.com/audio/jingle.mp3" }
```

Drop the escaping helper. When it renders the line for Claude, the API puts `url`, `path` and `error` in double quotes and escapes any double quotes and backslashes inside them, so send those three values without pre-escaping.